A paralegal supporting a two-lawyer legal team has just learned that a key email surfaced in a contract dispute. He is logging it and wants to know which labels are available for how significant the case now is. In the `/matter-update` skill of Anthropic's litigation-legal plugin, from the anthropics/claude-for-legal repository, that label is the matter's `materiality` field, and it takes one of four values: `reserved`, `disclosed`, `monitored` or `none`. A newly surfaced key document is a substantive event, so the skill has Claude show the current value alongside the options, using this prompt:

> "This event is substantive. Does it push `materiality`? Current: `[current]`. Options: `reserved / disclosed / monitored / none`. Change?"

The same prompt applies when the substantive event is new facts or a ruling on the merits.